**Q: We already use the regulatory-legal plugin in Claude Code. Am I right that the reg-monitor template in claude-for-legal is built from the same material rather than being a separate codebase?**

Yes. The `reg-monitor` directory in Anthropic's claude-for-legal repository shares its source with the `reg-change-monitor` Claude Code agent and with two skills from the regulatory-legal plugin, `reg-feed-watcher` and `policy-diff`. What the directory adds is the Managed Agent cookbook for `POST /v1/agents`, so a platform team can deploy the agent as a Claude Managed Agent behind its own workflow engine. The repository describes each template directory as a deploy manifest that references the canonical system prompt and skills from the matching plugin, which keeps one source of truth for both surfaces.